Amal, a helpdesk lead, sees an unfamiliar integration in the company's Claude setup and wants to email whoever added it and whoever last changed its settings.

List Connectors in the Claude API (`GET /v1/organizations/connectors`) lists the remote MCP servers an organization has added, each with `created_by` and `updated_by`. For a member, both look like this:

```json
{
  "email_address": "email_address",
  "name": "name",
  "type": "user_actor",
  "user_id": "user_id"
}
```

She checks `type` first. `created_by` can instead be an `api_actor` (an Admin API key), a `system_actor` (an automated Anthropic process) or null when unknown. `updated_by` can be an `api_actor`, or null until someone has changed the settings or when the last change was Anthropic's. A member's `name` and `email_address` are null once the person has left the organization or deleted their account.

This beta API (`anthropic-beta: ce-connectors-2026-09-16`) serves Claude Enterprise organizations only, not Claude Platform (Claude Console) or HIPAA-readiness organizations.